Tomás has taken over infrastructure at a small research nonprofit. A monthly spending cap for one staff member already exists in its Claude Enterprise organization, and he wants it tracked in code with everything else.

The Anthropic Terraform provider, in public beta, represents such a cap as `anthropic_beta_spend_limit`, and the resource supports import by spend limit ID, the tagged identifier of the form `spl_...`. A resource block for a per-user cap looks like this, with `amount` in cents for USD:

```terraform
resource "anthropic_beta_spend_limit" "example_beta_spend_limit" {
  amount = "50000"
  scope  = { user = { user_id = "user_01WxYzAbCdEfGhJkMnPqRsTu" } }
  period = "monthly"
}
```

He then runs `terraform import` with the resource address, replacing the placeholder with the limit's ID:

```shell
terraform import anthropic_beta_spend_limit.example_beta_spend_limit '<spend_limit_id>'
```

Afterwards, changing `scope` or `period` replaces the resource, and Terraform deletes the old limit before creating the new one.